**"Summarization with Claude"**

"Summarization with Claude", a Capabilities guide in the Claude Cookbooks, explores Claude's ability to summarize and synthesize information from multiple sources. It covers a variety of summarization techniques, including multi-shot, domain-based, and chunking methods, along with strategies for handling long-form content and multiple documents. The guide also explores how to evaluate summaries, which the Capabilities README says "can be a balance of art, subjectivity, and the right approach!"